# Decision Guide: Is AI Fluency for Students the Right Course for You?

AI Fluency for Students is a course on Claude Academy. Match what you are looking for against the cases below.

**You want a list of prompt tricks or a walkthrough of one tool.** The course is a poor match for that request. It goes beyond prompts, specific tools and short-lived tips, and spends its time on lasting principles for judging when AI should be used and in what way.

**You want to use AI for studying.** The course addresses this directly. After opening with the 4D Framework, it explores AI as a learning partner.

**You are thinking about work after school.** Career planning is part of the course too. AI as a career planning tool is covered together with the learning material, following the 4D Framework.

**You wonder what your own role is when AI is involved.** The final topic of the course is what it means to be "the human in the loop."

**You want AI to finish your work for you.** The course points in a different direction. Its goal is to turn AI from a tool that does work for you into a partner that helps you do your own work better.

**You are still undecided.** Begin with lesson 1, "Welcome to AI Fluency for students". It lays out the content of the course and explains why AI Fluency is an essential skill for students, which lets you judge the fit before going further.